The policy-monitor skill, from the privacy-legal plugin in Anthropic's anthropics/claude-for-legal repository, treats the website privacy policy as just one surface on which a company makes privacy commitments. According to the skill, binding commitments also appear in at least four more places that regulators actively scrutinize for inconsistencies: cookie consent banners and consent management platforms (CMPs), app store privacy labels, in-product consent flows, and sector-specific notices. Its instruction is to sweep all of these surfaces.